A logistics company is deploying a small Rust service in a container. The service receives Managed Agents webhooks, HTTP deliveries of events, and must check that each is genuine. The developer notices that the verification call takes only a body and headers, and can't see where the signing secret goes.

In the Rust SDK the secret comes in when the client is built. `Client::from_env()` reads it from the `ANTHROPIC_WEBHOOK_SIGNING_KEY` environment variable. Set that variable in the container's environment, create `client` with `Client::from_env()`, and verify each delivery through the beta method:

```rust
let event = client.beta().webhooks().verify(&body, &headers)?;
```

With the key supplied this way, the handler passes just the raw request body and the headers. The call checks the signature and timestamp and returns the parsed event.